"Code less, query more with sub-agents and data" is a session on the Code with Claude agenda, given by Kenta Yamamoto of primeNumber Inc. Its slot runs for half an hour, from 14:00 to 14:30, on the Founder stage. The talk is marked as presented in Japanese. Yamamoto is the only speaker listed for it.